**My Managed Agents client throws on any permission `reason_code` it hasn't seen before. Strict validation seems like good hygiene. Keep it?**

Drop the throw. A Claude Managed Agents client has to tolerate a `type` or `reason_code` in `event.evaluation` that it doesn't recognize. Branch on the values you know, such as the `'high_risk'` and `'indeterminate'` codes that accompany a server denial under the `auto` policy, and pass unknown ones through. Log `event.evaluation` from tool-use events too, since its `type` and `reason_code` serve as your audit record. Writing out the whole object in TypeScript keeps unfamiliar values intact:

```ts
if (
  event.type === 'agent.tool_use' ||
  event.type === 'agent.mcp_tool_use' ||
  event.type === 'agent.custom_tool_use'
) {
  console.log(event.id, JSON.stringify(event.evaluation))
}
```